EFS verification on Claude Models on Google Cloud (Google managed) consists of one test request and a bucket listing, done ahead of real traffic. For Enterprise Frontier Safeguards (EFS, in beta), the platform sends the test and then runs:

```bash
gcloud storage ls --long --recursive gs://YOUR_BUCKET_US/slab/
```

A new file should be there within a few minutes. A test that fails with `storage_bucket_required` points to two things to confirm: the region's bucket is active, and EFS is turned on for the project.